**Complete list of stop values for a TypeScript switch**

*I've written handlers for `end_turn`, `max_tokens` and `tool_use` on Claude API Messages responses. Those are the only three, correct?*

There are four more. The `stop_reason` field on a Messages response reports why the model quit generating, and it has seven values:

- `end_turn`: Claude finished naturally.
- `max_tokens`: output reached the request's `max_tokens` limit; raise it or stream.
- `stop_sequence`: a custom stop sequence was hit.
- `tool_use`: Claude wants a tool called; execute it and continue.
- `pause_turn`: the model paused and can be resumed, in agentic flows.
- `refusal`: Claude declined for safety reasons; read `stop_details`.
- `schema_enforcement_failed`: output never matched your schema; discard it and run no tools.

Your switch is missing `stop_sequence`, `pause_turn`, `refusal` and `schema_enforcement_failed`.